# Code review: exporting one day of memory versions

The submitted script calls the Claude API's beta List Memory Versions endpoint once and is meant to save the text of every version written on March 15, 2026.

```bash
curl -G "https://api.anthropic.com/v1/memory_stores/$MEMORY_STORE_ID/memory_versions" \
    -H 'anthropic-version: 2026-10-21' \
    -H 'anthropic-beta: agent-memory-2026-07-22' \
    -H "Authorization: Bearer $ANTHROPIC_API_KEY" \
    --data-urlencode 'created_at[gte]=2026-03-15T00:00:00Z' \
    --data-urlencode 'created_at[lte]=2026-03-16T00:00:00Z' \
    --data-urlencode 'limit=100'
```

**Headers: approved.** The URL, version header, beta header and bearer token are right. The endpoint also takes `anthropic-workspace-id`, but that header is optional.

**No text will be exported.** Whether a version includes `content` depends on `view`. Only retrieve operations default to `full`, while list, create and update operations default to `basic`. As written, every `content` value is `null`, so add `view=full`.

**`limit=100` will stop meaning 100.** The value is legal, since the range is 1 to 100 with a default of 20. After `view=full` is added, though, each page is capped at 20 versions.

**One request is not enough.** The response has `data` and `next_page`. Omit `page` on the first call, send each `next_page` value back as `page`, and finish when it is `null`.

**The upper bound overlaps the next day.** Both `created_at[gte]` and `created_at[lte]` are inclusive. A version created at exactly `2026-03-16T00:00:00Z` would land in this export and in the following one, so deduplicate on `id`.

**Order is newest first.** Results sort by `created_at` descending, with `id` as tiebreak. Reverse the collected list if the export should be chronological.